A Go application that already sends requests with `client.Messages.New` has to change its call site before it can use the advisor, an Anthropic-defined tool for the Claude API. The advisor belongs to the beta namespace of the Anthropic Go SDK. Such a request is sent with `client.Beta.Messages.New`, and the tool itself is declared with the struct `BetaAdvisorTool20260301Param`, whose version suffix is `20260301`.